An interactive fiction game lets its operators pick which Claude model narrates. The developer wants a "quicker narration" switch and has to decide which model choices should show it.

The switch corresponds to fast mode, which generates up to 2.5x higher output tokens per second at premium pricing. Its status depends on the model:

- Claude Fable 5.2 (`claude-fable-5-2`), Claude Mythos 5.2 (`claude-mythos-5-2`) and Claude Opus 5.5 (`claude-opus-5-5`) have fast mode available.
- Claude Opus 5.6 (`claude-opus-5-6`) has it on Claude Models on Google Cloud (Anthropic managed) and on Claude Models on Google Cloud (Google managed).
- Claude Opus 5 (`claude-opus-5`) has it in research preview.

For Claude Opus 5.6, then, the game should tie the switch to the platform as well as to the model. In the Messages API, the switch sets `speed: "fast"` on the request.